**Q: My company is six years old but we raised funding last year. I figure that still makes us eligible for Claude Startups. Correct?**

Yes, your company meets the stated criteria. Anthropic's October 6, 2026 announcement says startups "founded in the last five years or funded in the last two are eligible to apply" to Claude Startups, its program for founders building companies on Claude. Either condition is enough, so a six-year-old company funded within the last two years qualifies through the funding route. These criteria cover eligibility to apply, and members must still be approved. Timing matters as well: an October 13, 2026 update said the current cohort was full and Anthropic was not accepting new applications at that time.